**Ending a Claude Code goal early**

A goal in Claude Code makes Claude carry on across turns until a stated condition is met, and sometimes plans change before that point. To drop the active goal, pass one of six words to the same command that set it, `/goal`. The accepted words are `cancel`, `none`, `reset`, `off`, `stop`, and `clear`, so `/goal stop` and `/goal cancel` have the same effect as `/goal clear`.